**The `screen-deal` command in Claude for Financial Services**

Anthropic's GitHub repository anthropics/financial-services, titled Claude for Financial Services, holds reference agents, skills and data connectors for financial-services work. Its vertical plugins bundle skills, slash commands and data connectors by line of business. One of them covers private equity, and it includes a slash command named `screen-deal`, which screens an inbound deal that arrives as a CIM (confidential information memorandum) or a teaser, a shorter introductory deal document.

The command is defined in `plugins/vertical-plugins/private-equity/commands/screen-deal.md`. The whole file reads:

```markdown
---
description: Screen an inbound deal (CIM or teaser)
argument-hint: "[path to CIM/teaser file]"
---

Load the `deal-screening` skill and quickly evaluate an inbound deal against the fund's investment criteria.

If a file path is provided, use it. Otherwise ask the user for the deal materials or description.
```

The block between the dashed lines carries two fields. The `description` field states the command's purpose, and `argument-hint` shows the input that it accepts, a path to the CIM or teaser file.

Below that block are the instructions for Claude. The first names the skill to load, `deal-screening`, and sets the task: a quick evaluation of the deal, measured against the fund's investment criteria. The file does not list those criteria itself.

The second instruction makes the argument optional. When a path is supplied, Claude is told to work from that file. When none is supplied, Claude is told to ask the user for either the deal materials or a description of the deal.

The repository's README warns that nothing in it is investment, legal, tax or accounting advice, and that its agents draft analyst work product for review by a qualified professional.